Tomasz, AI governance counsel at a staffing firm, has been handed a proposal he considers high-risk and needs a formal write-up of its effects and the terms on which it could proceed. That document is an AI impact assessment, or AIA, and the ai-governance-legal plugin in Anthropic's claude-for-legal repository produces one with this command:

```
/ai-governance-legal:aia-generation
```

The output is a structured AIA that includes a regulatory classification and recommended conditions. A high-risk use case like Tomasz's is the example the plugin's cold-start-interview skill gives when it lists what the plugin does best after setup. The plugin does the drafting, and a lawyer reviews, verifies and decides, so Tomasz treats the assessment as a draft and not as a legal conclusion.